`/status` is the Claude Code command for confirming which managed settings sources were combined on a machine. Run it and read the `Setting sources` line. The check is useful after an organization sets `managedSourcesBehavior` to `"merge"` (v2.1.242 or later), the mode in which every admin source it delivers contributes keys to the policy.

```
/status
```